**Doesn't the Claude Rust SDK send the right beta header automatically once I set a beta field such as `.fallbacks(...)`?**

It doesn't. Setting a beta field on the request params leaves the header unset. You opt in by calling `add_beta()` with the beta's name. For server-side refusal fallbacks, that name is `server-side-fallback-2026-07-01`:

```rust
use anthropic::types::beta::messages::{BetaFallbacksParam, BetaMessageParam, MessageCreateParams};

let params = MessageCreateParams::new("claude-opus-5-6", [BetaMessageParam::user("Hello")], 16000)
    .add_beta("server-side-fallback-2026-07-01") // adds the header
    .fallbacks(BetaFallbacksParam::Default);     // sets the field
```

Send the request through `client.beta().messages()`. The rule covers other Claude API beta features in Rust too: compaction, for example, pairs `.context_management(...)` with `.add_beta("compact-2026-01-12")`. The `anthropic` crate is itself a beta release.